The owner of a small restaurant has an employee who has served tables, tended bar and covered the kitchen over the years, each at different pay. She uses QuickBooks Payroll and wants to know what this person earned in the current period. Taking the first rate in the record could give the wrong answer. The payroll-prep skill in Anthropic's small-business plugin notes that in QuickBooks Payroll one person can carry many pay rates, with zero hours on most of them. It tells Claude not to read a pay rate without checking the hours against it. For the restaurant owner, that means Claude looks at which of the employee's rates actually have hours in the period. A kitchen rate that shows zero hours is not the rate that this period's work was paid at.